The Claude Cookbook guide "Retrieval augmented generation" (published July 2, 2024) has an evaluation set in which one reference answer lists seven rollout practices:

1. Retry logic for error handling
2. Thorough staging and testing
3. Load testing
4. Error handling and logging setup
5. A gradual rollout
6. Documentation and training
7. Monitoring and alerting

In the recorded run, the judge, Claude 3.5 Sonnet, marked a generated answer correct because it covered all seven and contradicted none.